**Q: I'd have guessed Anthropic's frontend aesthetics prompt in the re:Invent 2025 demo pushes Claude toward clean standard fonts like Inter or Roboto. Is that right?**

No, it asks for the opposite. The `<use_interesting_fonts>` block of `prompts/FRONTEND_AESTHETICS_GUIDE.md`, in the archived repository `anthropics/riv2025-long-horizon-coding-agent-demo`, names those fonts as ones to stay away from: "Avoid generic choices like Inter, Roboto, Arial, etc." Claude is told to select distinctive, unique typography that matches the design context, and to push itself toward interesting, design-appropriate font choices. So Inter, Roboto and Arial appear in the guide only as examples of generic fonts, and the "etc." extends the instruction to similar choices.